**Which grader fits which check on generated code**

Whether generated code really solves what the user asked for is a judgment that calls for flexibility, so it is best handed to another AI model acting as a model grader. Whether the response holds only code, and whether that code is syntactically valid, are questions that custom program logic, known as a code grader, handles well. The Claude with Amazon Bedrock course on Claude Academy therefore groups Format and Valid Syntax under code grading and Task Following under model grading.